**Q: Our product lets customers use Claude through our app. Can Claude Code help update our integration so requests are tied to the right customer?**

Yes. The `claude-api` skill, an Agent Skill with reference material for the Claude API, has a user profile setup subcommand for the Messages API:

```text
/claude-api user-profiles
```

It changes your code to do two things: create user profiles for the end customers who use Claude through your product, and attribute requests to those customers.

Check which version you are running first. The `user-profiles` subcommand is available in the `claude-api` skill bundled with the latest version of Claude Code, so update Claude Code if your installation is older.